**Applying an Admin Console organization's settings after sign-in**

To have one Admin Console organization's settings take effect once a person has signed in, an administrator of a third-party (3P) Claude Desktop deployment names that organization in Claude Code's managed settings. One precaution applies when the settings file is new: adding `"parentSettingsBehavior": "merge"` is what keeps Desktop's policy in place. The key that holds the organization arrived on 2026-12-15 in v19.28495.1 and is called `allowedAdminConsoleOrgUUIDs`.